**Rendering the response from Claude's web search tool**

The response structure of Claude's built-in web search tool (`web_search_20250305`) is designed for rich UI rendering. The Claude Academy course "Claude with Google Cloud's Vertex AI" describes a typical layout in four parts. Text blocks are displayed as regular content. Web search results are shown as a reference list at the top. Citations are rendered inline, with links back to the cited material. Cited text is highlighted to show how Claude supports its statements.